Two practices improve the drafts from a Claude Cowork message sweep, the topic-grouped roundup of unread Slack, Teams and Gmail messages. The first is an example to match: the user drops one they like into the working folder, and Claude follows its structure and voice. The second is a request to mark uncertainty, made by adding "flag anything you're not confident about" to the prompt, which shows where to look first during review.